The argument that context engineering counts as much as model capability for AI-powered systems built at scale is made in an Anthropic article dated April 8, 2026. Context engineering here means controlling what a model receives to work with. Anthropic draws the case from the engineering lessons Carta Healthcare learned while building its Lighthouse platform for clinical data abstraction. The piece appeared in "How startups build with Claude," a series that Anthropic introduced as new and that covers hypergrowth organizations transforming their industries with AI. Its title is "How Carta Healthcare gets AI to reason like a clinical abstractor."